To change which hosts the egress allowlist holds from inside Claude Desktop on third-party (3P), open the in-app configuration window and go to **Capabilities**. Edit **Allowed egress hosts**, click **Apply Changes**, and finish with **Save & Restart**. Deleting every host leaves an empty list and not an unset key. Unsetting `allowedEgressHosts` again takes one more step, which is choosing **Not set** once no host remains.